If a Claude Code session on Fable 5.1 asks mid-session for consent to spend usage credits, and you dismiss the question or let it close without an answer, the turn can end there. The shortest message you may see is `Claude stopped here because Fable 5.1 now requires usage credits.` The two longer ones carry the error's name, "the prompt to confirm went unanswered":

```text
Fable 5.1 now uses usage credits · the prompt to confirm went unanswered · nothing was sent · answer it where this session is running, or /model to change
Fable limit reached · continuing on Fable 5.1 uses usage credits, and the prompt to confirm went unanswered · nothing was sent · answer it where this session is running, or /model to change
```